**If all our Claude Code sessions go through the self-hosted Agent Proxy, is every way out of a session covered?**

It isn't. The self-hosted Agent Proxy, which is in public beta, leaves three groups of paths open around a session, and an administrator has to plan for each one separately:

- Direct access to the Anthropic API, wherever the runner egress rule (the network rule you apply to runners' outbound traffic) permits it.
- The runner's secret, its environment, and its files, because a session runs as the runner's user.
- DNS, the cloud metadata server, and, in Kubernetes, the node that a pod runs on.

Keep the egress rule applied, limit the runner's privileges, secrets and host access, block DNS and metadata for the account or pod that sessions run as, and test the DNS, metadata and node paths.